Turning on Quick setup, the Claude Code organization setting that is off by default on Team and Enterprise plans, changes three things for members who use cloud sessions. They can connect GitHub with the `/web-setup` command, which is hidden while the setting is off. Browser onboarding skips the prompt to install the Claude GitHub App. Browser onboarding also creates the **Default** environment for them instead of showing the environment form. An environment is the saved configuration that controls a cloud session's network access, environment variables, and setup scripts.